`max_content_tokens` on `web_fetch` and `user_location` on `web_search` resolve to a single agent's value in a multiagent Claude Managed Agents session. The first caps fetched text entering context, and the second is an approximate location for searches. Domain lists are combined across agents, but these two settings are not. An agent's own value wins, the calling agent's value comes next, and the coordinator's is used last. Roster entries written as `{"type": "self"}` follow the coordinator.